# How to set an OpenTelemetry collector for Claude for M365 in a Claude Enterprise organization

These steps route telemetry from the Claude add-ins for Excel, PowerPoint, Word, and Outlook to an OpenTelemetry collector that you run. They apply to Claude Enterprise organizations and are carried out by an organization administrator. OTLP, which appears in the setting names, is the protocol that the add-in uses over HTTP to send traces and logs.

1. **Open the settings.** In the Claude admin console, go to Organization settings, then Data and privacy, then Monitoring, then Office Agents. Three settings are available there.

2. **Enter `otlp_endpoint`.** Give the collector's base URL in full, starting with `https://`, for example `https://otel-collector.example.com`. Do not end it with `/v1/traces`. The add-in adds `/v1/traces` when it sends spans and `/v1/logs` when it sends log records.

3. **Choose `otlp_protocol`.** This setting is required, and the accepted values are `http/json` and `http/protobuf`. Picking `http/protobuf` does not by itself change the format. The add-in sends OTLP/JSON under either value unless Anthropic has turned on Protobuf export for your organization.

4. **Add `otlp_headers` if the collector authenticates requests.** The setting is optional and uses the OpenTelemetry format of comma-separated pairs, `key1=value1,key2=value2`:

```text
Authorization=Bearer <token>
```

## If you entered a bad address

The add-in refuses some malformed addresses, such as one with a space in the host name. Edit the value in the same place in the Claude admin console. A correction made there takes effect the next time the add-in loads, so a task pane that already loaded the refused address picks up the fix on its next load.